Months ago, Dana's mother mentioned a particular bird feeder she wanted. Dana, a freelance illustrator who works on a Mac, remembers the moment but can't recall whether it came in a text or whether she jotted it down somewhere. Scrolling back by hand has turned up nothing. Claude can do the digging through two extensions in Claude for Desktop on a Mac: "Read and Write Apple Notes" and "Read and Send iMessages." Once Dana installs them, Claude is able to search her notes and messages for forgotten gift hints. She might ask: "Can you search through my notes and messages from the last few months? I think my mom mentioned a specific bird feeder. Pull out anything that looks like a gift hint." Both extensions are optional for gift planning with Claude.